**Our MDM profile for Claude Desktop holds only app-behavior keys, and our bootstrap server returns the rest. Can I count on values from the server when they touch the release channel or the restart timing?**

Not always. When an MDM (device management) profile contains only app-behavior keys, Claude Desktop ignores user or server values that could undo these keys:

- `releaseChannel`, which selects `stable` or `staggered` updates
- `relaunchEnforcementHours`, the hours users can keep working after a configuration change that needs a restart
- `configRecheckIntervalMinutes`, the minutes between the running app's checks for a changed managed configuration

Values entered by users are treated the same way as values from a server. If you use any value that could undo one of these three keys, set it in MDM.